**Racing an intruder at the login screen**

A developer at a cinema chain learns that someone with a manager's password may be logging in to Claude at this very moment. She fires off one logout and wonders whether that settles it.

It may not. The Admin API member sign-out (`POST /v1/organizations/users/{user_id}/sign_out`, in beta for Claude Enterprise) doesn't end a sign-in that's already under way. Such a sign-in can finish during the request or up to 5 minutes after it.

The follow-up depends on the kind of sign-in. If the audit log export, or the Activity Feed for organizations that have the Compliance API, shows the person signing in after the request, she sends the request again. Sign-ins to apps such as Claude Code aren't recorded in either place, so if the sign-in was to one of those, she resends after 5 minutes. The second request ends what the account gained since the first.